A developer at a ticketing company reads his MCP server's logs and finds malformed user IDs, a request for thousands of rows and a status value that does not exist. His parameters were all declared as plain strings and numbers.

The tool-design reference in the `build-mcp-server` skill (`mcp-server-dev` plugin) recommends tight parameter schemas to prevent bad calls. Its reasoning is that every constraint expressed in the schema is one fewer thing that can go wrong at runtime. It proposes these replacements: a regex instead of a bare `z.string()` for an ID, a bounded integer with a default instead of `z.number()` for a limit, and an enum instead of `z.string()` for a choice.

```typescript
z.string().regex(/^usr_[a-z0-9]{12}$/)
z.number().int().min(1).max(100).default(20)
z.enum(["open", "closed", "all"])
```

He applies the first to IDs, the second to limits and the third to status.